"Our analysts already use the sector-primer tool on their desktops. Do I have to rebuild it to run it from our own workflow engine?" The question comes from a platform engineer at a brokerage, and the answer is no.

In Anthropic's GitHub repository anthropics/financial-services, the `market-researcher` managed-agent template has the same source as the `market-researcher` Cowork plugin. Every agent in the repository ships two ways: as a Cowork plugin that analysts install, and as a Claude Managed Agent template that a platform team deploys. The directory `managed-agent-cookbooks/market-researcher` is the Managed Agent cookbook for deploying the agent through `POST /v1/agents`.

That directory is a deploy manifest that references the canonical system prompt and skills from the matching plugin, so there is one source of truth. The engineer deploys from the cookbook and gets the same agent with the same skills.